**The `<sandbox-name>-nonce` Secrets after a move to `v1beta1`**

Secrets whose names start with `<sandbox-name>-nonce` can need manual deletion after self-hosted Claude Managed Agents sandboxes move to Agent Sandbox `v1beta1` on GKE. This applies when an admission policy refuses the Secret edits in step 6 of the move, the loop that updates owner references. In that case, omit `secrets,` from the loop. Afterward, delete these Secrets whenever a sandbox from before the move is deleted, or its session can't get a new sandbox.

```bash
for object in $(kubectl -n cma get pvc,pods,services -o jsonpath='{range .items[?(@.metadata.ownerReferences[0].apiVersion=="agents.x-k8s.io/v1alpha1")]}{.kind}/{.metadata.name} {end}'); do
  kubectl -n cma patch "$object" --type=json -p '[{"op":"replace","path":"/metadata/ownerReferences/0/apiVersion","value":"agents.x-k8s.io/v1beta1"}]'
done
```